**Does Claude store mid-conversation system messages on the server to remember them? Are they ZDR eligible?**

Nothing is stored server-side after the response, and the feature is eligible for zero data retention (ZDR), with restrictions that apply to Covered Models.

A mid-conversation system message is a message with `role` `"system"` placed inside `messages` to change instructions partway through a conversation. It is a request-shape capability of the Claude Messages API: it concerns what your request may contain. Such messages flow through the standard inference path. If you use one of the Covered Models, the ZDR restrictions for those models still apply.